**`tool_choice` on Claude Fable 5.1 and Claude Mythos 5.1**

`tool_choice` is a request parameter for tool use whose types include `auto`, `none`, `any`, and `tool`. Claude Fable 5.1 and Claude Mythos 5.1 handle them as follows:

- `auto` and `none`: unchanged
- `any` and `tool`: not supported, and the request returns a 400 error

When tool inputs must be guaranteed to conform to a schema on either model, use strict tool use or structured outputs.